**So my stream ended halfway through a strict tool call, and I'm holding a half-built `tool_use` block. How do these streams end, and should I keep the block in the history when I try again?**

Leave it out. For strict tool use in the Claude API (`strict: true`, which holds tool inputs to your JSON Schema), a streamed call that ends unfinished leaves an open block, meaning one with cut-short input and no `content_block_stop` event. The stream finishes in one of three ways: with `stop_reason: "schema_enforcement_failed"`, with an early stop such as `max_tokens`, or with an `error` event. Whichever ending you see, the open `tool_use` block must not go into your next request, so remove it when assembling the messages.